Anthropic's ticket routing guide describes two ways to integrate a Claude-based routing script: push-based and pull-based. They are alternative answers to a decision that proper integration requires, which is how the script fits into the architecture of the greater ticket routing system. In push-based integration, the support ticket system triggers your routing service with webhook events. In pull-based integration, your code pulls the latest tickets on a given schedule and routes them at pull time.